**Surely the compaction beta header is only for the call that creates the summary? I'd like to drop it from normal turns.**

Keep it. On-demand compaction on the Claude API needs `compact-2026-09-04` on the compaction request and on every later request carrying the signed `compaction` block. In Python, pass `betas=["compact-2026-09-04"]` to `client.beta.messages.create`.

The two omissions produce different 400 errors. Without the header on the compaction request, the message is explicit: the `compaction` parameter `requires anthropic-beta: compact-2026-09-04`. Without it on a later turn, you get a validation error stating that `compaction` is not one of the expected content block types. That second message never mentions the header, so check for it when the error appears.